`include_default=true` is the parameter that makes the List Workspaces endpoint on Claude Platform include the default workspace; without it, that workspace is left out. This matters for the Rate Limits API, whose endpoint `/v1/organizations/workspaces/{workspace_id}/rate_limits` takes a workspace ID in its path. List Workspaces is one place to get those IDs. The other is the Workspaces page in the Claude Console, at `platform.claude.com/settings/workspaces`.